**Wrapper script, `checkout` hook and `--use-anthropic-git-proxy`**

In Claude Code self-hosted environments (public beta, Team and Enterprise plans), the operator's wrapper script is where credentials used during a session, such as push or API tokens, are minted per session. The runner image should hold no long-lived SSH keys, cloud-provider credentials, or personal access tokens granting more than a session needs. The wrapper can't supply credentials for the initial clone, which happens before it runs. Handle that clone with a `checkout` lifecycle hook, or with `--use-anthropic-git-proxy` when every repository in the session is on github.com.